`index.query` performs retrieval in the February 2024 Claude Cookbook Python notebook "Retrieval-augmented generation using Pinecone". Once the Pinecone index holds embedded product descriptions, a natural language question is embedded with the Voyage AI client `vo` and queried against the index, which returns semantically similar descriptions. The question uses `input_type="query"`, and the example asks for five matches with their metadata:

```python
question_embed = vo.embed([USER_QUESTION], model="voyage-2", input_type="query")
results = index.query(vector=question_embed.embeddings, top_k=5, include_metadata=True)
```